Feedback on outside counsel and vendors makes up 10,000 pieces, which The L Suite calls unbiased, in the body of knowledge that it offers members through a Claude plugin. The L Suite also counts 2,000+ hours of video content, 3,000 shared documents/artifacts, 300+ playbooks and 2,000+ annual discussion threads in that collection. Members of The L Suite reach this material through Lloyd, its plugin in the Claude marketplace.